The Drafting Notes template of the brief-section-drafter skill, in the litigation-legal plugin of Anthropic's claude-for-legal repository, closes with the label "Draft only — not a filing." It explains that filing the drafted text initiates or participates in a proceeding and carries Rule 11 / Rule 3.3 exposure. A licensed attorney must review it, edit it and take professional responsibility before it goes on the docket. The template's final instruction is "Do not file unreviewed."